# Argument by argument: a thinking titles call in the Anthropic Python SDK

Thinking titles are short lines that report what Claude is working on while it thinks. This program requests them from Claude Opus 5.6 through the Messages API.

```python
client = anthropic.Anthropic()

with client.beta.messages.stream(
    model="claude-opus-5-6",
    max_tokens=16000,
    betas=["thinking-display-titles-2026-12-01"],
    thinking={"type": "adaptive", "display": "titles"},
    messages=[
        {
            "role": "user",
            "content": "Plan a seating chart for 120 guests at 15 tables.",
        }
    ],
) as stream:
    for event in stream:
        match event.type:
            case "thinking":
                print(event.thinking, end="", flush=True)
            case "text":
                print(event.text, end="", flush=True)
```

**`client.beta.messages.stream`** is the streaming call on the beta client. Titles are a beta feature and are delivered only on streamed requests.

**`betas`** carries `thinking-display-titles-2026-12-01`. It belongs on each request, and `"titles"` without it returns a 400 error.

**`model`** can name other Claude 4 and later models. Supported values include `claude-sonnet-5-6`, `claude-haiku-5-5`, `claude-fable-5-2`, `claude-mythos-5-2` and `claude-mythos-preview`, along with older IDs such as `claude-opus-4-6` and `claude-haiku-4-5-20251001`.

**`thinking`** pairs a thinking type with a display value. The example uses adaptive thinking; extended thinking also works with titles.

**`case "thinking"`** prints the titles, and **`case "text"`** prints the answer. On the wire, every title is a separate `thinking_delta` event whose string ends in a newline:

```sse
event: content_block_delta
data: {"type":"content_block_delta","index":0,"delta":{"type":"thinking_delta","thinking":"Outlining the provisioning and replication setup step.\n"}}
```

That trailing newline is why `end=""` still leaves one title per line. Some events have `"thinking":""`. Printing an empty string with `end=""` shows nothing, but an interface with a status label should skip those events and display the most recent title.